To return a count, navigation URLs and the results themselves in one FHIR search response, a server uses three fields: `total` for the count, `link` for an array of objects made of `relation` and `url`, and `entry` for the array of results. These sit in a resource marked `"resourceType": "Bundle"` with `"type": "searchset"`, as laid out in the pagination reference of the `fhir-developer` skill in Anthropic's Claude for Healthcare plugin.

```json
{
  "resourceType": "Bundle",
  "type": "searchset",
  "total": 150,
  "link": [
    {
      "relation": "self",
      "url": "https://fhir.example.org/Patient?name=Smith&_count=10"
    }
  ],
  "entry": [
    {
      "fullUrl": "https://fhir.example.org/Patient/123",
      "resource": { "resourceType": "Patient", "id": "123" },
      "search": { "mode": "match" }
    }
  ]
}
```